**Page size when listing API keys**

Twenty items per page is what `GET /v1/organizations/api_keys` returns when the caller specifies no page size. That List API Keys endpoint of the Claude API allows any page size from 1 up to 1000, so an organization with more than 1000 keys needs more than one request to read them all. The optional numeric query parameter that changes the page size is `limit`.